**What number do I check my per-tag breakdown against?**

*First time building a cost dashboard. I have rows by project tag and want a grand total to verify them, but I don't know where it comes from.*

Send the same Usage and Cost Analytics API request again with its group-by values left out. The result is the total for your report by project or project tag. Then add up the grouped rows and compare. If the sum and the total differ only in the last few decimal places, that is rounding. A larger gap has another cause, and the first thing to verify is that your sum included the rows with no project or no tag value. Grouping by project and tag is in beta, with the header `analytics-usage-cost-2026-08-24`.